A loop running on `claude-haiku-4-5-20251001` or `claude-haiku-5-5` can keep its model when it migrates. The same goes for the four Sonnet IDs `claude-sonnet-4-6`, `claude-sonnet-5`, `claude-sonnet-5-5` and `claude-sonnet-5-6`. Seven Opus IDs qualify as well: `claude-opus-4-5-20251101`, `claude-opus-4-6`, `claude-opus-4-7`, `claude-opus-4-8`, `claude-opus-5`, `claude-opus-5-5` and `claude-opus-5-6`. These thirteen IDs are the Haiku, Sonnet and Opus models supported by Claude Managed Agents, the beta feature that replaces hand-written agent loops.